Invalid field IDs or values are checked for at the point where the research-agent pdf skill (anthropics/claude-agent-sdk-demos) builds the completed PDF. Should error messages be printed, FORMS.md directs Claude to fix the affected fields and rerun. The step that both validates the entries in `field_values.json` and writes the filled-in document is this script, run from the directory containing FORMS.md:

```
python scripts/fill_fillable_fields.py <input pdf> <field_values.json> <output pdf>
```